**Which role covers which task? A matching exercise for Claude Models on Google Cloud (Anthropic managed)**

Claude Models on Google Cloud (Anthropic managed) is the Claude API, run by Anthropic and reached through a Google Cloud project. Access is controlled by three predefined Google Cloud IAM roles, all granted on the project. They form a ladder: `roles/claude.viewer` (Claude Viewer), then `roles/claude.user` (Claude User), then `roles/claude.admin` (Claude Admin), with each one containing everything below it. For each task, name the lowest role that permits it.

1. **List the files in a workspace.** Claude Viewer is enough. It holds every `get` and `list` permission on workspace resources, and it is read-only.
2. **Count the tokens in a prompt.** This takes Claude User. Counting tokens is among the actions that Claude User adds, alongside sending messages.
3. **Create a batch or change a skill.** Claude User again, since it allows creating and changing workspace resources. Managing batches, files, skills and Claude Managed Agents resources all fall under it.
4. **Look at an existing batch while holding only `roles/claude.user`.** No second grant is needed, because Claude User already includes everything that Claude Viewer allows.
5. **Call an organization-level route.** Only Claude Admin qualifies. Such routes act on the Anthropic organization as a whole instead of on one workspace, and Claude Admin is the role that adds the permissions checked on the organization.
6. **Send a message while holding only `roles/claude.admin`.** This is allowed, because Claude Admin contains all of Claude User.